**Questions and answers on the ASM flattening guide**

*What is the guide, and where does it live?*
It is a reference file of the instrument-data-to-allotrope skill, which belongs to the Bio-Research plugin in Anthropic's knowledge-work-plugins repository on GitHub. It covers turning hierarchical ASM JSON, which holds instrument data, into flat 2D CSV tables for data engineering pipelines, spreadsheet analysis or import into a LIMS (laboratory information management system).

*Why does ASM need flattening at all?*
According to the guide, ASM is semantically rich, but its hierarchy does not suit the many systems that need flat tables.

*How deeply is ASM nested?*
The simplified cell-counting example shows the layers. At the top is a `cell-counting-aggregate-document`, containing a `device-system-document` and an array named `cell-counting-document`. An entry in that array has a `measurement-aggregate-document` with the analyst, the measurement time and a `measurement-document` array. Flattening gives each sample one CSV row.

*How are quantities stored?*
Each is an object with `value` and `unit` keys, as in this field for Sample_A:

```json
"viable-cell-density": {"value": 2500000, "unit": "(cell/mL)"}
```

*Which columns are standard for spectrophotometry?*
There are eleven. The set begins with `sample_id`, `wavelength_nm`, `absorbance` and `pathlength_cm`. It continues with `concentration`, `concentration_unit`, `a260_a280_ratio` and `a260_a230_ratio`, and it closes with `analyst`, `measurement_datetime` and `instrument_serial_number`.